**Q: I keep seeing ESC_ROUND in the math-proof siege skill. What actually changes when a run reaches it?**

ESC_ROUND is the escalation round of /math-proof:siege, the multi-round skill in the math-proof plugin for Claude Code, and its default is 4. From that round on, if the loop of rounds is still running, three things change. The wave cap, the most queries a round may send to workers, rises from WAVE (default 4) to WAVE_DEEP (default 10). Every worker is a `math-proof-worker-deep` subagent, the higher-effort kind. The plan brief also carries its escalation clauses. You can move the escalation earlier or later by setting ESC_ROUND to another whole number before the problem.